**Kickoff meeting agenda for a Claude application eval**

This agenda suits the first meeting between the engineer building an eval (inputs, a runner and a grader) and the person who will rely on its scores to make deploy decisions about a Claude app.

**Item 1: Name the flow.** Agree on a single flow. If the app has six flows that call Claude, it eventually needs six separate evals. The meeting picks the one in question, and the work stops there instead of growing into one grand eval for everything.

**Item 2: Decide where inputs come from.** If the answer is production traffic, the retention and PII (personally identifiable information) questions get asked in this meeting. They are not optional, and they have to precede the data pull. Raising them once the file has been committed is the failure to avoid.

**Item 3: Schedule the two sign-offs.** The owner will look at the input examples and confirm that they are the cases that matter, then look at the grading method and confirm that it measures the right thing. Material that only looks plausible, generated without being shown to the owner, yields an eval that nobody trusts.

**Item 4: Defer the cost figure.** Someone will probably ask for a price. Guessed token counts routinely miss by 3-10×, so the engineer commits to a method instead of a number: once the owner approves a pilot, run at least one real case, read its `usage`, and multiply by the planned volume. Old logs are not used as the basis.